**Pausing an agent in self-hosted Claude Managed Agents**

Pausing an agent is an operation in self-hosted Claude Managed Agents, added on December 9, 2026. It takes one request and has two effects: the agent's running sessions are interrupted, and new work is refused until you unpause the agent. A pause is not a guarantee that all activity ends, because some work can continue while the agent is paused.